A pet-adoption site's developer has a history checker that rejects any tool reply unless the matching call is in the message directly before it. The checker now flags the outcome of a long test run, which arrives after Claude has made another call.

The rule is too strict for async tools on the Claude Messages API. There a slow call gets a first result with `status: "running"` right after the call. Any later result, called a late result, is tied to the call by repeating its `tool_use_id`.

In the documented example with `claude-opus-5-6`, `run_tests` has the ID `toolu_01`. Claude then calls the `wait` tool as `toolu_02`. The final result for `toolu_01` comes in the last `user` message, after that `wait` call, and still carries `"tool_use_id": "toolu_01"`. The application should save the ID when the job starts. Late results return a 400 error on models older than Claude Opus 4.8.